**Q: I'm new to SSH sessions in the Claude Code Desktop app. It's telling me Claude Code is missing on the remote host. Do I have to log in to that machine separately and install it by hand?**

No, the retry in the Desktop app does the reinstall. In an SSH session you may see either of these messages:

- `Couldn’t start Claude Code on the remote host`
- `Claude Code is missing on the remote host`

Both have the same fix. Select **Try again**, or send your message again. Either action reinstalls Claude Code on the remote machine, meaning the host you connected to over SSH.